Imagine a verifier that files every unsuccessful consistency request under "caller mistake" and moves on. It would hide the very event that the beta Access Transparency transparency log is built to expose. If the checkpoint you hold was signed by the log for your organization, and the log cannot prove through the Compliance API that it still extends that checkpoint, the result is not a usage error. Its proper name is verification failure.